**Q: Which Code w/ Claude 2026 Tokyo session had NTT, Mizuho and Mercari in it, and who represented them?**

That was "Building AI-native across industries with NTT, Mizuho and Mercari", a Founder stage session at Code w/ Claude 2026 Tokyo. The agenda named one speaker from each company: Takashi Ebihara of NTT Inc, Tatsuto Fujii of Mizuho Financial Group, Inc., and Carlos Donderis of Mercari. It was scheduled for 10:00–10:30 Japan Standard Time (JST). In that same slot, the Builder stage had "What happens when domain experts can finally build" with Jason Tangen of the University of Queensland.